**Looking for a switch that the console doesn't have**

After upgrading his fleet, an IT lead notices new periodic requests to `downloads.claude.ai` and searches his organization's admin settings, without luck, for a way to point them at an internal server.

His organization configures Claude Desktop on third-party (3P) from the Enterprise Admin Console, and the requests fetch the signed model catalog that labels the model picker. In Claude Desktop 20.10192.0 or later, an app configured from the console fetches the catalog, and the console can't turn the fetch off or use a mirror. Before 20.10192.0, such an app never fetches it, which explains the change. Only organizations that don't use the console can turn the fetch off or use a mirror.

His model settings are safe, because what the console says about a model takes priority over the catalog. A blocked catalog request also affects nothing else, and sessions still start.